**The response `cursor` from `events/subscribe`**

The `cursor` returned by `events/subscribe` in SEP-3415, the Model Context Protocol Events extension (created 2026-10-05, Final), is a watermark: a position at or before which everything has been acknowledged or abandoned. It does not advance past unacknowledged events, so persisting it never skips anything. It lets a webhook client's cursor move forward during quiet periods, which keeps it from aging out of the upstream's retention window. For event types that do not support replay it is `null`.